**List External Keys (Claude API, beta)**

List External Keys is a beta endpoint in the organization section of the Claude API. It is called with the HTTP method GET at the path `/v1/organizations/external_keys`, and it returns the external key configs that belong to the organization making the call. The listing is scoped to the caller's organization, and the path contains no organization identifier. Each config comes back as a `BetaExternalKey` object.

```
GET /v1/organizations/external_keys
```